**How "a 30-minute sync at 10am" becomes tool arguments**

The request "Schedule a 30-minute sync with alice@example.com and bob@example.com on Monday, March 30, 2026 at 10am" states a date, a start time and a duration, but no end time. In the expected output of the Claude API calendar example, `claude-opus-5-6` sets `start` to `'2026-03-30T10:00:00'` and `end` to `'2026-03-30T10:30:00'`. The word "sync" becomes the `title` value `'Sync'`, and `attendees` becomes `['alice@example.com', 'bob@example.com']`. The optional `recurrence` field does not appear. These schema-shaped values for `create_calendar_event` arrive in the `input` field of the `tool_use` block.